**Keeping a Claude Code subagent from prompting during planning**

A custom subagent cannot leave plan mode while the main Claude Code conversation is planning; whatever permission mode it names, it remains in `plan`, unless it is an agent team teammate operating under the agent teams rules. You can, however, stop it from interrupting you with approval requests. Actions that plan mode would put in front of you get denied rather than prompted if the subagent's frontmatter contains this:

```yaml
permissionMode: dontAsk
```